Developers at Marcus's design agency report that the company's endpoint security software on their Macs stops Claude Code from launching, both in the terminal and inside VS Code. Marcus, the IT administrator, needs one rule that lets it through and survives new releases.

The fix on macOS is to allowlist Claude Code by the two values it is signed with:

- **Team ID**: `Q6L2SF6YDW`
- **Signing identifier**: `com.anthropic.claude-code`

Both the Claude Code CLI and the binary bundled in the VS Code extension carry these values, so the same rule covers the terminal users and the editor users. A rule built on them keeps matching after Claude Code updates.

Marcus should note that the Team ID is not unique to Claude Code. Other Anthropic apps, such as Claude Desktop, also use `Q6L2SF6YDW`, which is why the rule pairs it with the signing identifier.